**`old_string` in the Claude Code Edit tool**

`old_string` is the text that Claude Code's Edit tool replaces, and two checks apply to it. Under the match check, it must appear in the file exactly as written; one character of whitespace or indentation difference is enough to miss. Under the uniqueness check, it must appear exactly once. If the text occurs more than once, Claude has two options: supply a longer string whose surrounding context identifies a single occurrence, or set `replace_all: true` to replace every occurrence.